Before recommending an automated chat vendor to his board, the operations director of a Peruvian distributor wants to know whether many companies in the region already rely on it, or whether his firm would be one of the first.

The Claude Platform customer case study on Vambe gives a figure for this. It reported that more than 1,500 businesses across Latin America used Vambe's Claude-powered platform to automate sales conversations on WhatsApp and Instagram. Vambe is a Chilean startup building conversational AI for mid-sized businesses in the region. The director should read the number as the count stated at the time of the case study: 1,500+ businesses, located across Latin America, using the platform for sales conversations on those two messaging apps.